While building a viewer for a real-estate agency, Marcus displays what outside tools send back, which is sometimes a floor-plan picture. One day he expects a picture and finds words in its place, and he wants to know whether his parser broke.

In the beta Messages API of the Claude Platform, the content of an MCP tool's result has the type `BetaMCPToolResultContent`, which is one of two blocks:

```
BetaMCPToolResultContent = BetaTextBlock or BetaMCPToolResultImageBlock
```

`BetaMCPToolResultImageBlock` is an image that an MCP tool returned. When an image is left out, a `text` block takes its place. Text standing where Marcus expected an image is therefore a defined case. His viewer should check each block's kind and render both text and images, without assuming that an image always arrives as an image block.